Diagnosing a failed 3D print goes step by step: read the slicer settings, form a guess, ask for one measurement, revise the guess. A printer maker's support bot does all this in one modest conversation, and its developer wonders whether handing steps to cheaper helper models would lower the bill.

An orchestrator, where a frontier Claude model delegates to lower-cost workers, suits this badly. For work that is one dependent chain, or that fits in a single context without a long cost tail, the orchestrator's model alone at lower effort came out ahead in every case Anthropic measured on earlier models, namely the harder BrowseComp set and DeepWideSearch. Delegation won in just two situations: routine work with a long cost tail, and work larger than one context window. Try lowering effort on the single model.